A freight-quote company maintains admin tools in five languages, and each needs a "lift the per-run spending limit" action. The limit is the budget on a Claude Managed Agents deployment (beta, header `managed-agents-2026-04-01`), a dollar cap copied onto each session the deployment starts.

Clearing it means sending `"budget": null` in the deployment update, and the SDKs spell that null differently:

| SDK | Syntax |
| --- | --- |
| Go | `Budget: param.NullStruct[anthropic.BetaManagedAgentsBudgetLimitParam]()` |
| Java | `.budget(Optional.empty())` |
| C# | `Budget = null` |
| Rust | `.budget(Nullable::Null)` |
| PHP | `requestOptions: ['extraBodyParams' => ['budget' => null]]` |

On a deployment the action is reversible, since a budget can be set again later, and changes apply to sessions started afterward. The same syntax on a session update removes that session's budget permanently.